Imagine Claude calls the `web_fetch` server tool and two of your own client tools at once, and your code returns output for just one of the two. The Claude API rejects that follow-up user message. The same thing happens if the message opens with other content before the results, or if it includes no `tool_result` block whatsoever. All of these fail at an earlier point than the unresolved-server-tool error and produce the client tool error instead:

```text
`tool_use` ids were found without `tool_result` blocks immediately after: toolu_01PjgRJLbXrXEMZwDNYLnBqk. Each `tool_use` block must have a corresponding `tool_result` block in the next message.
```